**Q: I'm new to the JVM world and want to try the Kotlin weather server from the MCP quickstart. What has to be on my machine before I start?**

You need JDK 17 or higher, with both `java` and `gradle` installed. Java can be downloaded from the official Oracle JDK website (https://www.oracle.com/java/technologies/downloads/). Once it is installed, verify it from a terminal:

```bash
java --version
```

Confirm that the reported version is 17 or above. Gradle is what you use next to initialize the project with `gradle init`. The Kotlin Model Context Protocol (MCP) quickstart also assumes that you are familiar with Kotlin and with LLMs like Claude.